`baseUrl` tells `Foundry\Client::fromEnvironment()` in the Anthropic PHP SDK where to reach Claude on Microsoft Foundry. Its value follows the pattern `https://<resource>.services.ai.azure.com/anthropic/v1`. The method needs either this argument or `resource`, so leaving out both is not allowed. The API key does not appear in the call below, because it is read from the `ANTHROPIC_FOUNDRY_API_KEY` environment variable.

```php
use Anthropic\Foundry;

$client = Foundry\Client::fromEnvironment(
    baseUrl: 'https://<resource>.services.ai.azure.com/anthropic/v1',
);
```